Duvo moves from first conversation to production deployment with measured savings in eight weeks on average, according to Anthropic's case study on the operations agent startup. Duvo's own team also estimates that about 40% of team capacity is freed up on average across enterprise procurement, supply chain, and retail operations. That capacity comes from reducing manual work.